**`/model` in Claude Code 2.1.153**

The `/model` command opens Claude Code's model picker. Version 2.1.153 (May 28, 2026) changed it to save the selected model as the default for new sessions, matching how the IDE behaved. Pressing `s` in the picker switched models for the current session only. The earlier `d` action was replaced by `s`, so anyone who had customized the `modelPicker:setAsDefault` keybinding had to rename it to `modelPicker:thisSessionOnly` in keybindings.json.